Contractors ask a renovation estimating agent about tile and lumber, and its builder wants it to look only at four supplier websites. The agent runs on Claude Managed Agents, so she needs to know where in the agent's setup such a limit belongs.

It belongs on the agent toolset, the agent's set of built-in tools. The toolset's `configs` include entries for `web_search` and `web_fetch`, and each entry takes one of two lists: `allowed_domains` (only these hosts are reachable) or `blocked_domains` (these hosts never are). She puts the four suppliers in `allowed_domains` on both entries, because each tool carries its own list.

Managed Agents applies rules that the Messages API does not: a list holds at most 64 domains, the domains must be ASCII, and `web_fetch` domains cannot include a path. Web domain restrictions in Managed Agents are in Beta and require the `managed-agents-2026-04-01` header.